Dollar figures for an eval hill-climbing run can be filled in whether or not the full report viewer is present. With the viewer on disk, the cost is derived by the viewer itself; without it, whoever runs the `/claude-api hillclimb` loop works it out row by row from the recorded `model` and `usage`. Either route yields `cost_usd`, which feeds the status table's `$/run` and `spend` columns.